`processed_at` can drive pending-to-acknowledged UI state for the events a client sends to a Claude Managed Agents session. A `null` value means queued, and a timestamp means processed. In this TypeScript example, `stream` is the session's event stream, and `onQueued` and `onProcessed` are callbacks you write:

```ts
for await (const event of stream) {
  if (event.type === 'user.message') {
    if (event.processed_at == null) onQueued(event.id)
    else onProcessed(event.id, event.processed_at)
  }
}
```